**`Set-Content` and quote characters in `acceptEdits` mode**

`Set-Content` is normally auto-approved on in-scope paths (the working directory or `additionalDirectories`) when Claude Code runs in `acceptEdits` mode with the PowerShell tool enabled. A positional argument that contains a quote character is an exception, and this command still prompts because of the apostrophe:

```powershell
Set-Content .\notes.txt "It's done"
```

Claude Code can't statically validate an argument whose quoted and unquoted readings differ. Passing the content through a named parameter such as `-Value` avoids the prompt.